`set_permission_mode()` in Python and `setPermissionMode()` in TypeScript switch a Claude Agent SDK session to another permission mode while it is streaming, and the change applies immediately. Python calls the method on a `ClaudeSDKClient`; TypeScript calls it on the object `query()` returns, as in `await q.setPermissionMode("acceptEdits")`. One use is moving to `acceptEdits`, which auto-accepts file edits, after looking over Claude's initial approach.

```python
import asyncio
from claude_agent_sdk import ClaudeSDKClient, ClaudeAgentOptions


async def main():
    async with ClaudeSDKClient(
        options=ClaudeAgentOptions(permission_mode="default")
    ) as client:
        await client.query("Help me refactor this code")
        await client.set_permission_mode("acceptEdits")
        async for message in client.receive_response():
            if hasattr(message, "result"):
                print(message.result)


asyncio.run(main())
```